A game studio generates side-character dialogue with the Claude API. Its lead programmer has five cost ideas and is ready to start with whichever is easiest to code, then report a savings figure for each.

A cost pass works in the other order. Before any code changes, every lever the profile makes applicable is sized by its savings ceiling, the most it could save, so that the shortlist can be ranked. The form of each number depends on the data behind it, because an estimate and a measurement must not look the same in a report:

- Usage and cost reports: a dollar range labeled `measured`.
- App-side `usage` logs or only a reported bill total: a percentage of the current bill, with dollars in parentheses.
- Code read alone: relative buckets or an order-of-magnitude band, without specific figures.

Levers the studio's platform doesn't support are dropped before sizing.